Two features are on the roadmap of a used-camera marketplace. One has Claude search the web for recent selling prices and compute a fair range. The other has Claude crunch the marketplace's own listing exports, with no web access involved. The developer needs a cost estimate for running the code.

Both use the Claude API's code execution tool, the sandbox where Claude runs code, but the pricing differs. Code execution is free when it is used with the web search or web fetch tools, which covers the price-range feature.

The export feature falls under hourly pricing: each organization gets 1,550 free hours per month, and usage beyond that costs $0.05/hour. At 1,200 hours in a month, the code execution charge is zero. At 2,000 hours, the 450 extra hours cost $22.50. The allowance is counted per organization.